# Briefing: TRES Finance reports for three kinds of audit request

**Scope.** The descriptions below come from the report catalog in tres-report-advisor, the report-recommending skill of the TRES Finance plugin for Claude Code. Columns marked (T) are in token units and those marked ($) are fiat values.

**Evidence of past balances as collected.** Asset Balances - Archives (`ARCHIVED_BALANCES`, a Balance Report) draws on actual commit snapshots. The catalog recommends it when the exact data that was collected matters more than a reconstruction, for example when audit evidence must be commit-based or when trends are analyzed over all commit dates. A commit must have been completed at or near the date in question, whereas Asset Balances with Time Capsule reconstructs the balances. The export has four tabs: Fiat Value Summary, Amount Summary By Application, Amount Summary and a 36-column raw_data tab. Commit Time, Historical Balance (T/$), Running Balance (T/$), Balance State and Unit Price are among its key columns.

**Movement in cost basis over a period.** Cost Basis Roll Forward (`COST_BASIS_ROLL_FORWARD`, a Cost Basis Report) links opening cost basis to closing cost basis. Its tabs are Summary, Inventory Reconciliation and raw_data, which has 29 columns. The bridge runs through Open/Close Cost Basis ($), Open/Close Inventory (T), and Acquisitions, Disposals and Fees in both units, with Realized Gains ($), Unrealized Gains ($) and Check columns.

**Questions about individual tax lots.** Lot-level audit is one of the uses that the catalog gives Cost Basis Stack Per Wallet. The others are FIFO/LIFO verification, impairment testing (ASC 350), fair value reporting (ASU 2023-08), IFRS (IAS 38), and tax-loss harvesting, which means finding lots with negative unrealized gains.